`credential_read_only` is the Claude API beta error code, sent with HTTP status 400, for a credential that is read-only. The reason given for that status is that the credential is changed in claude.ai. Details come as a `BetaCredentialReadOnlyErrorDetails` object, which lists a single field holding the same code:

```json
{"error_code": "credential_read_only"}
```